`settings.guest_policy` is a read-only nested block in the Anthropic Terraform provider's `anthropic_beta_claude_tag_slack_workspace` data source. It describes what Claude does in a channel while a Slack guest is in that channel. The block has three nested attributes, named `allow`, `channel_only` and `restrict`, and the nearest settings level that sets the policy decides it.

```hcl
output "guest_policy" {
  value = data.anthropic_beta_claude_tag_slack_workspace.main.settings.guest_policy
}
```